An IP address of `0.0.0.0` and a user agent of `UNKNOWN` on a chat rename in the Claude Compliance API activity feed are placeholders, used when Claude's built-in chat-renaming tool gave the chat its new name. The chat's owner is recorded as the actor. The marker for this case is `acted_through` set to `claude_tool` on the `claude_chat_updated` activity, and that marker does not establish that the owner requested the name or agreed to it.

```json
{
  "type": "claude_chat_updated",
  "claude_chat_id": "claude_chat_01HX...",
  "acted_through": "claude_tool"
}
```